Personal keys and service account keys can authenticate to the Admin API workspace endpoints on Claude Platform, on the condition that the key is scoped to the organization. A key of either type that is scoped to a single workspace does not work there. Organization scope does not add privileges. A personal key has the permissions of its user, and a service account key has the permissions of its service account.